Kenji, an identity administrator, added a custom permission for his company's API to the Claude for Office add-in's manifest. Right afterwards, his settings service began rejecting every token because the audience no longer matched the app's client ID.

The cause is `entra_scope`. When that key is set in the manifest, the Bearer token that the add-in sends to the bootstrap endpoint (the admin-hosted per-user config handler) is an access token, not an ID token. The `claude-for-msft-365-install` bootstrap command changes two checks for this case:

- `aud` must equal the API's Application ID URI, `api://<guid>`, and not the client GUID.
- `scp` must contain the scope or scopes you defined. If `entra_scope` names more than one, `scp` is a space-delimited list.

Kenji leaves the rest alone: the `iss`, `exp` and `oid` checks and signature verification work the same way for access tokens.